The supervisor of a utility company's call center is writing a short procedure for agents whose join attempts get rejected. The screen they use says `Cobrowse code not found` and shows `30308`, and she wants concrete steps to follow with a developer's help.

That number is the pincode-not-found error on the Zoom-hosted CoBrowse agent desk. The cobrowse-sdk troubleshooting guide in the Zoom plugin for Claude recommends these fixes, among others:

- Ensure the customer session is active and not expired before the agent joins.
- Use the latest PIN emitted by `pincode_updated`, the SDK event that the guide treats as authoritative for agent entry.
- Have the agent re-enter a fresh PIN from a newly started customer session.

Her procedure tells agents to ask the customer to start a new session and read out the new PIN. The developer confirms that the customer's screen shows the latest `pincode_updated` value.